A support lead at a bicycle shop has two helpers for drafting customer replies, one built on Claude Sonnet 4.6 and the other on Claude Opus 4.6. When customers ask about a gear system launched in November 2025, he puts the question to both and treats agreement between them as confirmation.

That cross-check is weak, and the knowledge cutoff explains why. A knowledge cutoff is the date up to which a Claude model's training data extends. Claude Sonnet 4.6 and Claude Opus 4.6 were both trained on data up until August 2025, so the two share the same boundary. Each may be unaware of information from after August 2025, and each may lack accurate information about a November 2025 launch. For products released after that cutoff, he should confirm the details with the manufacturer's current materials.